Perspective AI, according to its Claude marketplace listing, conducts customer research through AI-moderated conversations instead of surveys. The listing contrasts this with a survey, which "collects whatever the question happened to ask." In Perspective AI an AI interviewer talks with each person in a real conversation, asks a follow-up when an answer is vague, and returns the quotes together with the structured data behind them.